**Replacing "about" with a real number**

A cost forecast that plugs in 6,600 input tokens per browser request rests on a rounded figure. To size one particular request ahead of time, send it to the token counting endpoint, whose result is an estimate. To learn what the request really used, read `usage` in the Messages API response, which holds the exact count. These two checks apply to requests that declare the browser use tool, `browser_toolset_20260801`, whose published overhead figures are all approximate.